**Dict input schemas and `Annotated` in Python**

A dict schema is the short way to declare a custom tool's arguments in the Python Claude Agent SDK. It maps names to types, as in `{"latitude": float}`, and the SDK converts it to JSON Schema for you. `Annotated` adds a field description that Claude sees: wrap the type and give the text alongside it. The dict form requires every key it lists.

```python
from typing import Annotated

plain = {"latitude": float}
described = {"latitude": Annotated[float, "Latitude coordinate"]}
```